To decide whether a received Zoom Scribe webhook signature matches the one computed locally, the partner-built Zoom plugin's batch example calls `crypto.timingSafeEqual`. The `crypto` module is brought in with `import crypto from 'crypto';`. The call takes two buffers, the first made from the received signature and the second from the expected one:

```js
crypto.timingSafeEqual(Buffer.from(signature), Buffer.from(expected))
```

Whatever this comparison yields becomes the return value of the function `verifyZoomWebhook`.